Genspark is an all-in-one AI workspace for business. Kay Zhu, its co-founder and CTO, built it on the belief that AI should free people to follow their heart, and Anthropic's Problem Solvers page says he built Genspark to make that possible at scale. The page lists Genspark among six companies building on Claude.